React Aria, a plugin in the Claude marketplace on claude.com, offers three tools for browsing the React Aria documentation:

- `list_react_aria_pages`
- `get_react_aria_page_info`
- `get_react_aria_page`

All three names appear under the Tools heading of the plugin's listing. The plugin works with the React Aria documentation content available at https://react-aria.adobe.com and is meant for building accessible UI components with React Aria.